**We already have a commitment with Anthropic. I believe we can put it toward Checkmarx. True?**

That is right. Checkmarx, the application security platform whose Fusion engine and Triage and Remediation Assist agents use Claude's reasoning, is available through the Claude Marketplace. An organization that has an existing Anthropic commitment can apply that commitment to buying Checkmarx there. The condition is having such a commitment already in place. Checkmarx's marketplace listing invites prospective buyers to contact the team to find the right path for their organization.